**My guess is that the Claude Code Setup plugin dumps a giant list of every automation that might conceivably fit my repo. True?**

No, the list is short. With the skill in the Claude Code Setup plugin, Claude scans your codebase and recommends only the top 1-2 automations in each category. There are five categories:

- MCP servers, which are external integrations
- Skills, which are packaged expertise
- Hooks, which are automatic actions
- Subagents, which are specialized reviewers
- Slash commands, which are quick workflows

So a scan yields one or two picks per category, chosen for the code that Claude examined. The plugin is in Anthropic's anthropics/claude-plugins-official repository on GitHub, under `plugins/claude-code-setup`.